Why might one request to create an `mcp_oauth` vault credential get 403 from a `limited` cloud sandbox before December 14, 2026, while a similar one does not? In the Claude Managed Agents beta, one form of the call already fails with every organization's key. The other form, which includes `auth` updates (`Auth` in C# and Go), gets its 403 in stages from that date for another organization's key and at a later date for the session's organization's key. The early-failing form is the one carrying a `refresh` block, written `Refresh` in C# and Go.